# Troubleshooting: MCP Notifications That Behave Like Requests

**Applies to:** clients and servers implementing the Model Context Protocol (MCP), specification 2026-07-28.

**Symptom A: the sender waits for an answer that never comes.** A notification is a one-way JSON-RPC message, and its receiver MUST NOT send a response. Silence is therefore correct behavior. Remove any code that waits for a reply after sending a notification.

**Symptom B: your implementation replies to incoming notifications.** A dispatcher that writes a result or error for every inbound message breaks the same rule. Notifications travel in both directions, from client to server and from server to client, so check the dispatcher on both sides.

**Symptom C: outgoing notifications contain an `id`.** One possible cause is a shared message builder that stamps an ID on everything it produces. Notifications MUST NOT include an ID. Compare the output with the permitted shape:

```typescript
{
  jsonrpc: "2.0";
  method: string;
  params?: {
    [key: string]: unknown;
  };
}
```

The message carries `jsonrpc` set to `"2.0"`, a `method` string, and optionally a `params` object with string keys. Omit `id` altogether rather than filling it with a placeholder.

**Confirming the correct structure.** When your own types disagree with a peer's, consult the TypeScript schema at `schema/2026-07-28/schema.ts` in the modelcontextprotocol/specification repository on GitHub. It is the source of truth for all MCP messages and structures. For an automated check, use `schema.json`, the JSON Schema that is automatically generated from the TypeScript definition for tooling.